A developer at a regional bus company is used to writing short scripts that call Claude once and exit. Now she is asked to build something that approves or blocks staff prompts, on a machine where adding third-party packages takes weeks.

Inference hooks, available only to Claude Enterprise organizations, reverse the direction she knows. What she builds is an AI security server: a long-running HTTPS service that Anthropic calls, not a one-shot request. It receives signed `POST` requests, verifies them and answers with a verdict.

Verification needs no extra package in Python, because the standard library already covers HMAC:

```python
import base64
import hashlib
import hmac
import time
```

These modules decode the secret, compute and compare the HMAC-SHA256 signature, and check the timestamp. Since the requests follow the Standard Webhooks specification, a team that prefers ready-made code can instead use that project's verification libraries, published for most languages.